**What's the bare minimum I need to define a subagent in the Claude Agent SDK?**

Two strings. A subagent is a separate agent instance that your main agent spawns for a focused subtask, and you configure one with an `AgentDefinition`. Its required fields are `description`, a natural-language statement of when to use the agent, and `prompt`, the agent's system prompt, which defines its role and behavior. Every other field, including `tools` and `model`, is optional. This Python example is a complete definition:

```python
from claude_agent_sdk import ClaudeAgentOptions, AgentDefinition

options = ClaudeAgentOptions(
    agents={
        "test-runner": AgentDefinition(
            description="Runs and analyzes test suites.",
            prompt="You are a test execution specialist.",
        )
    }
)
```

The TypeScript SDK requires the same two fields in each entry of the `agents` option.